A logistics company's platform team keeps a script that syncs GitHub repositories into a Claude Tag Bundle, the resource that holds repositories, plugins, credentials and domain entries. One night a sync request returns `503`, and the script's generic handler resends it in a loop until morning.

The Claude Tag API (beta, Claude Enterprise organizations only, header `anthropic-beta: experimental-claude-tag-2026-10-21`) calls for different handling when a `503` comes from a Bundle's repositories or plugins. The failed request might have stored something, so the script should first read the list again and see what is there. If the change is still needed, it retries with exponential backoff. It should also cap the number of attempts, because some causes of this `503` last and further retries won't clear them.